Checking that a beta event has the type `agent.message` is a string comparison in Claude API C# SDK v13 (API version `2026-10-21`):

```csharp
if (message.Type.GetString() == "agent.message") { }
```

In v12 the same test compared `message.Type.Value()` with `BetaManagedAgentsAgentMessageEventType.AgentMessage`, a member of an enum that v13 removed along with the other enums for required one-value properties. When the goal is to find out which variant a union holds, the tools are the same as in v12: its `TryPick*`, `Switch`, and `Match` methods.